**Why some memory is missing after the move to Claude Enterprise**

A note from the old cloud provider setup of Claude Desktop may be absent in Claude Enterprise because a note of the same name already existed on that computer, or because Claude couldn't confirm it belonged to the organization. A project's memory may be absent because Claude Desktop had already started moving that project's memory to the user's Claude account. **Instructions for Claude** aren't copied either. These are among the exclusions, not a complete list, of the word-for-word memory migration that Anthropic turns on per organization.